**Writing onboarding notes for devs who'll run our Anthropic Java SDK project on their laptops. What should I say about credentials?**

Tell them to keep credentials in the environment and let the client resolve them. For local development, the preferred setup is the default factory method:

```java
import com.anthropic.client.okhttp.AnthropicOkHttpClient;

var client = AnthropicOkHttpClient.fromEnv();
```

Each developer then supplies credentials in one of the ways that `fromEnv()` understands: setting `ANTHROPIC_API_KEY`, setting `ANTHROPIC_AUTH_TOKEN`, or signing in with `ant auth login` so that a profile exists. Your notes should also say plainly not to hardcode an API key as a string in the code. The same client serves the beta Claude Managed Agents calls, for example `client.beta().sessions().create`.